**`availableModels` plus `enforceAvailableModels`: an example**

Used together in a Claude Code settings file, `availableModels` and `enforceAvailableModels` restrict both named model selections and the `/model` picker's **Default** option. The settings below limit named selections to Sonnet and Haiku models and make **Default** resolve to the first of them that is available. `enforceAvailableModels` requires Claude Code v2.1.175 or later, and when managed settings are deployed it is read from them alone.

```json
{
  "availableModels": ["sonnet", "haiku"],
  "enforceAvailableModels": true
}
```